A private offer for Claude Platform on AWS is accepted in AWS Marketplace. During sign-up on the Claude Platform on AWS service page in the AWS Console, the AWS Console looks up any private offer associated with your account and prompts you to accept it there. For the terms of a private offer, contact your Anthropic account representative.